**My HTTP wrapper blindly retries every 5xx. Is that OK for the Claude Tag API?**

Not for every request. In the Claude Tag API (beta, Claude Enterprise organizations only), a `503` is usually temporary and a `500` is an internal error, and you handle both the same way: resend the unchanged request with exponential backoff, and limit the number of retries.

Exclude two kinds of request from that blind resend:

- A request that creates a Bundle.
- A request for a Bundle's repositories or plugins.

For repositories or plugins, read the list again to see what was stored, then retry with backoff only if you still need the change. If all retries fail, stop retrying and look for a lasting cause.